# Exercises: how long to hold Claude's `wait` call

With async tools on the Claude Messages API, Claude calls the wait tool when it has nothing to do or say until a slow tool's result arrives. The application then holds the call, meaning it leaves it unanswered. Two optional values bound the hold: `max_wait_seconds` in the tool's declaration and `timeout_seconds` in Claude's input. In each exercise, one call is running and `wait` is the response's only call.

**1.** The declaration has `max_wait_seconds: 600`, and Claude sends `timeout_seconds: 120`. What is the limit?

*120 seconds, the smaller value. The application applies it, because the API doesn't act on either number.*

**2.** Neither value is set. What is the limit?

*There is none, so the application should consider setting its own.*

**3.** The 120 seconds pass and nothing has arrived. What does Anthropic recommend as the answer's `content`?

*`No news. The wait ended after 120 seconds.` The number counts the whole seconds of the hold, and it's `0` for a call that wasn't held.*

**4.** A progress update with `status: "running"` goes out in the same message. Does the wording change?

*Yes. Any late result, running or final, calls for `A result arrived.` The wording tells Claude how the wait ended, and the API doesn't check it.*

**5.** A job has hung. Will the limit end the loop of waits?

*No. It covers one wait, and Claude can call `wait` again. The application gives up by ending the async call early.*

**6.** A developer raises the limit to `86400`, the maximum for `max_wait_seconds`. What can that cost?

*The prompt cache. A wait that outlasts the cache's lifetime loses it.*